**What's a cheap way to find out whether the answer key for my Claude eval has mistakes in it?**

Sample ten cases and re-derive their expected answers independently, working each one out yourself instead of nodding along to the stored label. Then compare your answers with the key.

The check matters because wrong ground-truth labels put a ceiling on the accuracy your eval can measure. When the label is wrong, a correct response gets marked as a failure, so the score is capped for reasons that have nothing to do with the model. Borrowed datasets need the check as much as homemade ones: widely used benchmarks routinely carry meaningful label error, so a benchmark's popularity is no evidence that its labels are clean.